**Q: What's slack-gif-creator in Anthropic's skills repo for?**

It is a skill for making animated GIFs that are optimized for Slack. Skills are folders of instructions, scripts and resources that Claude loads dynamically for specialized tasks, and this one lives at `skills/slack-gif-creator/SKILL.md` in the anthropics/skills GitHub repository. Its description says it offers knowledge and utilities of three kinds: constraints, validation tools and animation concepts.

The description also states when the skill applies. It should be used when users request animated GIFs for Slack, with a request like "make me a GIF of X doing Y for Slack." The file itself calls the skill a toolkit of utilities and knowledge for that job.